Double-check the customer and the key before you finish setting up a dedicated workspace in the Claude Console, since neither can be changed once set: the customer link is fixed and attaching a key is permanent. For a Claude Platform customer with their own bucket, you choose that bucket for each of the two storage settings, add their key if they have one, and select both **Enterprise Frontier Safeguards** and **Use this workspace exclusively for one of your customers**. All of this happens under **Create workspace** on the Workspaces page, with the Organization Admin role.